**Q: I've hit two things with Zoom RTMS. Earlier I got handshake errors, and now my web UI just sits there showing nothing. What usually causes each?**

The fast decision tree in the Zoom plugin's RTMS 5-Minute Preflight Runbook (anthropics/knowledge-work-plugins) covers both. Handshake or auth errors point to a wrong credential pair or a wrong session ID field; Meetings and Webinars use `meeting_uuid`, and the Video SDK uses `session_id`. A frontend that appears idle points to the backend bridge not being connected, and the runbook says it is not an RTMS source issue. That follows from its view of RTMS as backend-first media ingestion, where the frontend consumes backend outputs over something like WebSocket or SSE. Check that link between backend and UI.